# Support thread: "Same PHP code, but Claude Sonnet 5 won't cache"

**Question.** Our PHP service labels product reviews using an 800-token prompt marked with `cache_control` for prompt caching. With Claude Sonnet 5.5 on the Claude API, repeated requests read the stored prefix. With Claude Sonnet 5 in Microsoft Foundry, they never do, and no exception is thrown. Is Foundry stricter?

**Answer.** The platform isn't the cause. A model has one minimum cacheable prompt length across the Claude API, Claude Platform on AWS, Claude Models on Google Cloud (Google managed) and Claude in Microsoft Foundry, wherever it is available. Amazon Bedrock (`bedrock-mantle`), which AWS operates, is the one to look up separately, because the Bedrock documentation covers its minimums, failure behavior and usage field names.

The model change explains it. Claude Sonnet 5.5 caches from 512 tokens. It shares that lowest tier with Claude Sonnet 5.6, Claude Haiku 5.5, Claude Opus 5.6, 5.5 and 5, Claude Fable 5.2, 5.1 and 5, and Claude Mythos 5.2, 5.1 and 5. Claude Sonnet 5 needs 1,024 tokens, and 800 falls short.

Silence is expected here. A prompt below the minimum is answered without caching, marked or not, and no error comes back.

**To confirm,** inspect the response usage. In PHP, as in Java, the fields are `cacheCreationInputTokens` and `cacheReadInputTokens`. C# and Go name them `CacheCreationInputTokens` and `CacheReadInputTokens`, and the API's own names are `cache_creation_input_tokens` and `cache_read_input_tokens`. When both are 0, nothing was written or read, most likely because of length.

**Follow-up from the asker.** Both fields were 0 on Claude Sonnet 5.